An IT administrator who manages Windows workstations is asked to approve a sandboxing tool. He wants to know which account the confined process runs as and which Windows mechanisms hold it in.

On Windows, Anthropic Sandbox Runtime (`srt`) runs the sandboxed process under a dedicated local user account named `srt-sandbox`. Three further mechanisms accompany that account. The first is a Windows Filtering Platform (WFP) egress fence, a barrier on outbound traffic, keyed on the account's SID (security identifier). The second is a write-restricted token. The third is a set of explicit ACEs (access control entries) on the working tree. This design differs from the other platforms that `srt` supports: macOS uses `sandbox-exec` with Seatbelt profiles, and Linux uses bubblewrap with network namespace isolation.